**I already built token refresh for Linked billing. Can I reuse that logic for signing in with Claude, and when am I even supposed to refresh?**

Don't assume the billing behavior carries over. Signing in with Claude (beta) has separate refresh rules, and they take the place of the ones written for billing connections. For instance, a sign-in refresh replaces the refresh token, and the old one gets no grace period.

Refresh whenever your app needs an up-to-date ID token, the signed JWT that identifies the person. Confirming that their access hasn't ended is a typical reason. Send a token request to `https://auth.claude.com/v1/oauth/token` with `grant_type` set to `refresh_token`, plus the `refresh_token` you hold. You have one only if the sign-in included the `offline_access` scope.